Analysis of technology adoption, competitive intelligence and market insights depends on having data about companies. One Claude marketplace listing says that its plugin supplies Claude with such data in two forms: B2B (business-to-business) technographic data, meaning the technologies that companies use, and B2B firmographic data, meaning company profiles. The plugin described in that listing is Phoenix by HG Insights.